Mei is a front-end developer at a travel agency, sketching a table of the company's Claude API memory stores. Before choosing columns she needs to see what a single entry looks like.

A call to the beta List Memory Stores endpoint (`GET /v1/memory_stores`, with `anthropic-beta: agent-memory-2026-07-22`) returns store objects in its `data` array. An example entry:

```json
{
  "id": "memstore_01Wf3kQ8tZxB2mVr7HcJ4aNd",
  "archived_at": null,
  "created_at": "2026-03-15T10:00:00Z",
  "description": "Per-user preferences and project context.",
  "metadata": {},
  "name": "User Preferences",
  "type": "memory_store",
  "updated_at": "2026-03-15T10:00:00Z"
}
```

That example has eight fields. Mei can show `name` and `description` as readable labels, use `created_at` and `updated_at` for date columns, and key each row on `id`. In this entry `type` is `"memory_store"`, `metadata` is an empty object and `archived_at` is `null`, so her code should handle a null there.